A solo attorney has started taking design work alongside trademarks, and she has also grown more cautious about how quickly she escalates disputes. She wonders where her assistant records each of these things.

Two sections of the ip-legal plugin's profile hold them, and both appear on the map that `/ip-legal:customize` shows. The plugin is part of Anthropic's claude-for-legal repository.

The IP practice profile section sets which IP types are in scope: patent, trademark, copyright, trade secret and design. It also sets the practice orientation, which is prosecution, transactions, enforcement or in-house portfolio.

The Risk posture section is conservative, middle or aggressive. It covers what each level means for clearance thresholds, for FTO (freedom-to-operate) opinions and for cease-and-desist escalation.

Her design work belongs in the first section and her new caution in the second. The skill has Claude make one change at a time.